**What does `--approve-harness` do, and who is supposed to run it?**

*I saw the flag on the eval runner and guessed it was a routine option for Claude to add.*

That guess is wrong about who runs it: the flag is yours. Passing `--approve-harness` records the current harness hash, which covers the runner, any lockfile beside it or in the directory it runs from, and the files in `_state.json.harness_paths`. Subsequent runs are compared with that recorded value and exit with code 2 if theirs differs. The stop exists so that you see the diff and accept it before the eval continues. An unattended `/claude-api hillclimb` round must therefore never pass the flag.